**Resending a cut-off Claude response fails with "final block cannot be thinking"**

*A response got cut off while Claude was still reasoning. I appended it to the history and resent everything, hoping it would pick up from there. Instead:*

```text
messages.{i}: The final block in an assistant message cannot be `thinking`.
```

The Claude API returns this 400 `invalid_request_error` when the request closes on an assistant message whose last block is a `thinking` block, the kind that holds Claude's reasoning. A truncated response like yours is a frequent source.

You have two ways out. One is to keep the assistant message and add a `user` message after it. The other is to delete the cut-off message and send the request again with a larger `max_tokens`.